**Q: Python can calculate a margin perfectly well. Why does the comps-analysis skill care whether the cell holds a formula or the result?**

A: Because the spreadsheet model must update automatically when an input changes. The comps-analysis skill in anthropics/financial-services requires every derived value, whether a margin, a multiple or a statistic, to be an Excel formula referencing input cells, never a pre-computed number pasted in. It calls a hardcoded margin "a silent bug waiting to happen". When building a comparable company analysis with Python and openpyxl, Claude is told to write the formula string:

```python
cell.value = "=E7/C7"
```

and not the computed result:

```python
cell.value = 0.687
```